The platform lead at a small game studio suspects that some build jobs run on more compute than they need. Separately, testers keep asking her where to find the files each build produces.

The CircleCI MCP Server, CircleCI's hosted connector for Claude, supports pipeline health and efficiency work of both kinds. Claude can identify underused resource classes, the compute sizes assigned to jobs, which helps her right-size compute and control costs. It can also list the artifacts her builds produce, so build outputs can be retrieved without hunting through the CircleCI UI. Two tools in the connector's list match these tasks by name: `get_job_resource_usage` and `list_job_artifacts`. She asks Claude which resource classes look underused, or which artifacts a given build created.